**Q: I keep seeing Floot mentioned alongside Claude. What is it?**

Floot is a plugin listed in the Claude marketplace. Its purpose is building and hosting websites and mobile apps, and the listing's one-line summary reads: "Build and host websites and mobile apps using your own Claude subscription." Two jobs are covered there. Claude does the building, meaning it writes the code inside a Floot project, and the finished app gets hosted online. The subscription involved is the one you already have with Claude. According to the listing, that is why you don't buy any AI credits from Floot. The plugin works in Claude, Claude Code and Cowork.